**I'm building a little activity feed that shows recent changes to my agent's memory. Which call gives me the changes, and will I need to reverse the order myself?**

Use ListMemoryVersions in Claude Managed Agents (beta), and for a latest-on-top feed no reversing is needed, because results come back newest-first:

```
GET /v1/memory_stores/{memory_store_id}/memory_versions
anthropic-beta: agent-memory-2026-07-22
```

The path is scoped to a memory store, the persistent container of text documents (memories) that survives across sessions. Each item in the response is a memory version, an immutable `memver_...` snapshot of one mutation, with an `operation` of `created`, `modified` or `deleted` that your feed can use as a label. Only an oldest-first timeline would require reordering on your side.